Feature-risk-assessment is a skill in the product-legal plugin of Anthropic's Claude for Legal that has no slash command. It takes a deep dive into the risk of a single feature when launch review flags it. Launch-watcher, also part of product-legal, is a scheduled agent that monitors the launch tracker for upcoming reviews. Output from the plugin is a draft for attorney review and is no substitute for a lawyer.